# Memo to the Java, PHP and Rust service owners: adopting Claude Managed Agents

Your services will call Claude Managed Agents, which is in beta, through the Anthropic SDK for each language. This memo lists the dependencies and one naming difference to watch.

**Java.** Gradle builds add one line:

```kotlin
implementation("com.anthropic:anthropic-java:3.27.0")
```

Maven builds use the same coordinates:

```xml
<dependency>
    <groupId>com.anthropic</groupId>
    <artifactId>anthropic-java</artifactId>
    <version>3.27.0</version>
</dependency>
```

**PHP.** Composer installs the SDK and Guzzle in a single command:

```bash
composer require "anthropic-ai/sdk" "guzzlehttp/guzzle:^7"
```

**Rust.** Two `cargo` commands are involved, one for the SDK and one for `tokio` with the `macros` and `rt-multi-thread` features:

```bash
cargo add anthropic
cargo add tokio --features macros,rt-multi-thread
```

**The host list.** An environment defines the sandbox where an agent runs, and it can use `limited` networking with a list of permitted hosts. That list is generally written `allowed_hosts`. In the Java and PHP SDKs the name is `allowedHosts`. Colleagues on C# and Go will see `AllowedHosts`.

Whatever the spelling, the list reaches further than the sandbox. Under `limited` networking it also applies to the agent's web search and web fetch tools, although those tools run outside the sandbox. An environment with no hosts listed gives those tools nothing to return: no pages and no search results. Any service whose agent relies on web search or web fetch must add the hosts it needs to the list.